Two teams are merging their services, and the operations engineer handling the configuration notices that each one names its Zoom event-signing value differently. She wonders whether she has to track down two separate credentials.

She needs only one. In the Zoom plugin, a partner-built Claude plugin in the anthropics/knowledge-work-plugins repository, the webhooks skill's environment-variable reference lists `WEBHOOK_SECRET_TOKEN` as an alias. It holds the same secret token as `ZOOM_WEBHOOK_SECRET`, under alternate naming.

```
ZOOM_WEBHOOK_SECRET=<Secret Token>
WEBHOOK_SECRET_TOKEN=<the same Secret Token>
```

Both names are filled from the same place: Zoom Marketplace -> Event Subscriptions -> Secret Token. That token serves for HMAC signature verification of webhook payloads, the event messages Zoom sends to an app. `ZOOM_WEBHOOK_SECRET` is the name the plugin marks as required, and the plugin prefers it for current implementations.